An operator who changes course during a Docker Compose restore of self-hosted Claude Managed Agents can still go back to the new release, provided the restored and current databases haven't been swapped yet. Backing out takes two commands in two places. The old release's Compose directory gets `docker compose down`, and after that the new release's directory gets `docker compose up --build -d`.